**What outside guests can do in a Claude artifact**

Email invitations, in beta on the Pro, Max, Ultra, Team, and Enterprise plans, let you give a specific person access to a Claude artifact as a Viewer, Commenter, or Editor. One artifact can hold up to 50 people invited from outside your organization, and that count includes both pending and accepted invitations. A pending invitation lapses after 30 days, an accepted one never expires, and the emails are written in English.

An outside guest with Editor access can make changes and can invite other people, the same as editors inside your organization. The artifact's owner gets a notification when someone else sends an invitation or changes an invited person's access. Two limits apply to these Editors: they can't delete the artifact, and images and videos are the only files they can upload.

Guests with Commenter or Editor access can leave comments, with restrictions. They can't mention people, and no email notifications about comments reach them. Asking Claude in a comment is closed to them too, except for Editors in a doc. Commenting is unavailable to guests on a sheet and on any artifact that is also shared with "Anyone with the link."

Some functionality doesn't carry over. Parts of the artifact that use Claude may not work for guests, and parts that use your connectors don't work for them. Docs and sheets are handled differently: a person invited to a doc or sheet can ask their own Claude to work on it, within the access you gave them.